**Q: I found Claude for iOS in the App Store's pending updates list. What do I press, and which version will I end up with?**

Tap "Update" next to Claude for iOS. That updates the app to the newest version, which is what to try when the latest features aren't showing up. If you need to get back to the list later, open the App Store, tap the "My Account" button or your photo at the top of the screen, and scroll down.

Enterprise users should note an exception: with Claude for Intune, the managed version of Claude for iOS for Enterprise plans, your IT team controls update timing if your organization installed it through Intune.